**Checklist: before running a Claude Code background session in `bypassPermissions` mode**

This mode disables most permission prompts and safety checks, so confirm each item first.

**The environment is isolated.** Run only in a container, VM, or dev container without internet access.

**You know which guarded files become writable.** Protected paths, which other modes prompt for, send to a classifier, or deny, are allowed here. That covers tooling files such as `.npmrc`, `.yarnrc`, `.yarnrc.yml`, `.pnp.cjs`, `.pnp.js`, `.pnp.loader.mjs`, `.pnp.data.json`, `.pnpmfile.cjs`, `bunfig.toml`, `.bunfig.toml`, `.bazelrc`, `.bazelversion`, `.bazeliskrc`, `.pre-commit-config.yaml`, `lefthook.yml`, `lefthook.yaml`, `.lefthook.yml`, `.lefthook.yaml`, `gradle-wrapper.properties`, `maven-wrapper.properties`, `.ripgreprc`, and `pyrightconfig.json`.

**Your acceptance of the bypass permissions warning is in the right file.** A background session honors an acceptance recorded in user or managed settings. In `~/.claude/settings.json` it looks like this:

```json
{
  "skipDangerousModePermissionPrompt": true
}
```

**You have not relied on a local copy of the key.** Interactive sessions count the key in `.claude/settings.local.json` or a `--settings` file as acceptance, but `claude agents` doesn't, so it can show a warning you never see interactively. Accept it there, and Claude Code adds the key to `~/.claude/settings.json`, where `claude agents` looks.

**The session really started in the mode.** After launching with

```bash
claude --bg --permission-mode bypassPermissions
```

watch for this notice:

```text
Bypass permissions was requested at launch and ignored · if that was you, ~/.claude/settings.json needs "skipDangerousModePermissionPrompt": true
```

It means the session found no acceptance in user or managed settings and ignored the request. Add the key to `~/.claude/settings.json`, then start a new background session.